**Q: I assumed a finished workflow run reports back to the coordinator as a thread message I can see on the stream. My integration test hangs looking for it. What am I missing?**

That message never comes. In Claude Managed Agents (beta), a dynamic workflow run doesn't deliver an `agent.thread_message_received` when it ends. After `workflow_run.status_ended`, the server passes the agent an ending notice, and this notice isn't an event on any stream.

The agent then takes a turn on the notice, and the events of that turn are visible. Have your test look for `workflow_run.status_ended`, followed by the agent's turn. One exception applies: a run ended by the session being archived or terminated gets no notice and no turn, and `session.status_terminated` follows instead.